**Can a marketplace entry say which Claude Code versions a plugin supports?**

One plugin needs a recent build. Some teammates are on very old installs, but I assume those just skip a field they don't know.

**Answer:** Some old versions don't skip it. The field is `engines`, an object on the plugin entry in `marketplace.json` that holds a semver range under the `claude-code` key:

```json
"engines": { "claude-code": ">=2.1.400" }
```

`engines` requires Claude Code v2.1.323 or later. Versions v2.0.15 through v2.1.75 reject the whole `marketplace.json` when any entry has the field, so a single use breaks the marketplace for those teammates. To keep it working on v2.0.15 through v2.1.75, omit `engines` from every entry.